"We're keeping this model and this effort setting; can better phrasing make responses arrive sooner?" A Claude API developer asking this needs candidate wordings tried against the project's eval, its check on answer quality. If no eval can be run yet, that comes first, with `/claude-api build-eval` available to create it. With a runnable eval in place, the tool for trying wordings is `/claude-api hillclimb`, set to the goal "Cut latency".